Passing one image check does not mean a picture clears the others on Claude. A 6000x4000 px photo fits within 8000x8000 px, yet it exceeds the Amazon Bedrock cap if its base64 encoding is above 5 MB; the Claude API and Claude Models on Google Cloud (Google managed) allow 10 MB. Placed in a request with over 20 images, it faces a tighter dimension rule. Once accepted, it is usually shrunk to the model's native resolution. These are the three per-image limits: file size, dimensions and native resolution.